**Is there a way to let Claude bail out early based on what's in the input, instead of at a fixed token count?**

Yes: stop sequences in the Claude API can act as content-aware early exits. Pick a sentinel, meaning a distinctive marker string, and register it as a stop sequence. Then tell the model in the prompt to emit that string when it cannot proceed. For a code-review task the instruction might be:

```text
If the submitted diff cannot be reviewed, output <CANNOT_REVIEW>.
```

With `<CANNOT_REVIEW>` registered as a stop sequence, the model stops there instead of spending output tokens explaining why it couldn't do the job. This differs from `max_tokens`, a backstop the model never sees, which cuts the response off whatever its content.